Access to self-hosted Claude Managed Agents has to be requested, since the product is not open by default. The people to ask are your Anthropic account team. There is one case where no request is needed: you are already a member of a Claude Console organization that has been granted access. In that case, go to platform.claude.com, sign in to the Claude Console, and switch to the organization that holds the access.